For tasks that remain inside webpages, a Claude API request that declares the computer use toolset (`computer_toolset_20260801`) can declare the browser use tool too. Each toolset operates independently and has a coordinate frame of its own. Because both have members with identical names, `screenshot` and `key` among them, an application can't route a call by `name` alone. The value that identifies which toolset a call belongs to is `toolset_name`.